**Someone on my team claims Claude Sonnet 5.6 can't do compaction with preserved thinking on Azure or anywhere on AWS. True?**

That overstates it. Claude Sonnet 5.6 is absent from exactly one list: Amazon Bedrock's. Microsoft Foundry (hosted on Azure) includes it, and so does Claude Platform on AWS, along with the Claude API, Claude Models on Google Cloud (Google managed) and Microsoft Foundry (hosted on Anthropic).

The other supported Sonnet, Claude Sonnet 5.5, has no gaps and is listed on every platform, Bedrock included, so it's the Sonnet to use there. Keep in mind that the feature, which lets thinking blocks in the turns you keep after an API-written summary stay valid, is in beta on the Messages API and needs the `compact-2026-09-04` header.